SEP-2596, the Model Context Protocol (MCP) feature lifecycle policy created 2026-04-17, has a deprecation take effect only when its specification revision is released. One consequence concerns replacements. A replacement feature introduced in that same revision is proven over the twelve-month deprecation window itself, so it does not have to ship in a separate, prior revision for that purpose.